**One Claude Managed Agents session, one custom tool call, yet my trace has two anthropic.sessions.events.stream spans. Did the connection drop and retry?**

Two stream spans are expected with the Claude Cookbook's Python client loop. The first stream reads until the session goes idle with stop reason `requires_action`. Your code runs the custom tool, and the `sessions.events.send` request delivering the `user.custom_tool_result` starts the next turn. The loop then reopens the event stream to read that turn. Under your own parent span, the order looks like this:

```
anthropic.sessions.create
anthropic.sessions.events.stream
run_tool get_latest_version
anthropic.sessions.events.send
anthropic.sessions.events.stream
```

`run_tool get_latest_version` is a span your code creates around the tool. Both stream spans end with status UNSET, which is normal for event streams, so alert only on ERROR. OpenTelemetry tracing is in beta, and span names can change.